**Q: My Claude Duet export missed messages even though `updated_at` never moved. Bug?**

I only refetch a Compliance API session transcript when its `updated_at` changes.

**A:** It's expected behavior. A Claude Duet session can gain messages without its `updated_at` changing, so that timestamp can't be your only trigger. Refetch these transcripts periodically.

Claude Duet sessions are returned, in beta, by the remote session endpoints for Claude Enterprise organizations. Identify them by `product_surface` set to `claude_duet`, then call the messages endpoint with the session ID:

```bash
curl --fail-with-body -sS \
  "https://api.anthropic.com/v1/compliance/apps/sessions/remote/$SESSION_ID/messages" \
  -H "x-api-key: $ANTHROPIC_COMPLIANCE_ACCESS_KEY" \
  -H "anthropic-version: 2026-10-21"
```

Keep paginating until `next_page` is `null`.